A contractor can't install plugins from a startup's private git repository, and Lena, who owns the Claude Code marketplace there, wonders whether she can drop an access token into the catalog so that installs work for everybody.

There is nowhere to put it: no field in `marketplace.json`, the marketplace's catalog file, holds a git token. Claude Code's access to a git-hosted marketplace or plugin follows each user's own git setup, so the contractor needs access to the repository through git on their own machine.

Plugins delivered from an `archive` source have another option. Their entry can set `headers`, or `headersHelper`, a command whose output supplies headers for the download. The command must exit successfully within 10 seconds and print a JSON object of string values, or the download doesn't happen. Authentication names such as `Authorization` are kept, while names such as `Host` and `Cookie` are dropped.